**Q: Which model IDs can an agent use?**

For Create Agent (`POST /v1/agents`) in the Claude API's Managed Agents beta, the listed model strings include these, grouped by family:

- Opus: `claude-opus-5-6`, `claude-opus-5-5`, `claude-opus-5`, `claude-opus-4-8`, `claude-opus-4-7`, `claude-opus-4-6`
- Sonnet: `claude-sonnet-5-6`, `claude-sonnet-5-5`, `claude-sonnet-5`, `claude-sonnet-4-6`
- Fable: `claude-fable-5-2`, `claude-fable-5-1`, `claude-fable-5`
- Haiku: `claude-haiku-5-5`, `claude-haiku-4-5`, `claude-haiku-4-5-20251001`

Pass one directly as the `model` parameter, or as the `id` field when `model` is a configuration object. Two more strings, `claude-opus-4-5` and `claude-opus-4-5-20251101`, are also listed but are deprecated and will reach end-of-life on January 22, 2027, with `claude-opus-5-5` as the migration target.